Some tool calls in Claude Managed Agents are handled by the developer's application, not by Anthropic. The application learns of such a call when an `agent.custom_tool_use` event arrives from the agent. Before executing anything, it checks the event's `evaluated_permission`, and it runs the tool only when the call is allowed. The outcome goes back to the agent in a `user.custom_tool_result` event. Tools that work this way are called custom tools.